**Q: What are my auth options for Claude in Microsoft Foundry? I've used API keys everywhere so far and planned to do the same for a Claude Mythos model.**

Two methods are supported: API keys and Microsoft Entra ID tokens. For Claude Mythos models, change your plan and use Entra ID tokens.

An API key comes from your deployment in the Foundry portal and travels in the `api-key` or `x-api-key` header. An Entra ID token is an access token you obtain from Entra ID, after enabling Entra ID authentication on your Foundry resource, and you send it as `Authorization: Bearer {TOKEN}`. Entra ID also lets you manage access with Azure role-based access control. Both methods call endpoints of the form `https://{resource}.services.ai.azure.com/anthropic/v1/*`, where `{resource}` is your resource name.